**Meeting minutes: capacity planning for a ticket-summary service on Claude Platform on AWS**

*Present: Ines (Admin role in the Claude Console), Dao (backend), Ruth (budget).*

**1. Token figures.** Dao brought daily totals. Ines pointed out that the **Request higher limits** form on Claude Platform on AWS asks for **Peak tokens per minute**, split into **Input** and **Output**, so the busiest minute is what matters. Dao will also subtract tokens read from the cache from **Input**. For most models they do not count toward input-token limits, a rule called cache-aware ITPM.

**2. Two models, one pair of numbers.** The figures apply to each model ticked in **Which models?**. The service uses Claude Opus 5.6 and a second model with lighter traffic. The second model's numbers will go in the free-text field, **What are you building, and why do you need higher limits?**, together with the use case.

**3. Spend cap.** Ruth wants a higher usage tier and monthly spend cap and found no field for either. Both belong in that same free-text field. Her estimate of $8,412.60 becomes 8413 in **Expected monthly spend**, which takes whole US dollars.

**4. Growth speed.** Dao noted that the tier's rate limits and spend cap are not the only constraints. Ramp limits also apply, and they cap how quickly the organization's token usage on a model can rise. The rollout plan must allow for them.

**5. Submission.** An organization gets one form request per 24 hours, so Ines will click **Send request** only after Ruth has reviewed the draft. No field may be left empty, though rough numbers are acceptable. Anthropic support reviews the request and answers the one address in **Contact email**, which will be the team mailbox.